Stop, wait or answer: every reply in Anthropic's Python loop for async tools (Claude Messages API) ends in one of these, after its text has been printed. The loop answers when the reply contains tool calls, and it waits for background work to deliver late results when the reply contains none. It stops when the reply ended for any reason besides `tool_use` or `end_turn`. Hitting `max_tokens` is an example, since it can cut a tool call short, and such a reply stays out of `messages`. The deciding field is `stop_reason`:

```python
if response.stop_reason not in ("tool_use", "end_turn"):
    return
```